In the script below, `FIRST_AGENT` is a shell variable that links two `ant` CLI commands for Claude Managed Agents. The first line lists agents as bare IDs with `--transform id --raw-output`, trims the list to one with `head -1`, and stores the result. The second command passes the stored ID to `--agent-id` and lists that agent's versions in `jsonl` format.

```bash
FIRST_AGENT=$(ant beta:agents list --transform id --raw-output | head -1)

ant beta:agents:versions list --agent-id "$FIRST_AGENT" --format jsonl
```